A hospital supply wholesaler has wrapped its order system in a Model Context Protocol (MCP) server so that tools can look up shipment status. The server runs on an office subnet with no public address. For now, a developer exports order rows to a spreadsheet each morning and pastes them into a prompt so Claude can answer questions about delays.

The feature that fits is the MCP tunnel. A tunnel gives Claude a route to an MCP server that is private, which lets a server inside a company's own network be used with either Claude Platform or Claude Enterprise. The wholesaler picks the product where the server will be used. For an app built with the Messages API or Managed Agents, that is Claude Platform, where tunnels are in research preview and access must be requested. For staff working in claude.ai, it is Claude Enterprise, with access through the Anthropic account team.